**Review step for imported `server.json` launches in MCP Inspector v2**

An imported `server.json` can define a command that launches an MCP server, so the MCP Inspector v2 web client makes you review it before saving. The review shows the exact command and every environment-variable value, flags runtime-control variables such as `NODE_OPTIONS` and `npm_config_registry`, and requires your confirmation. Some imports never get that far: a package with an invalid environment-variable name or unsafe tokens is rejected.